Imagine an agent loop about to send three tool results back to the Claude API in one `user` message. The elapsed seconds belong in only one spot: the end of the third result's text, after a blank line. The opening request is handled differently, since it holds a task and no tool output; there the seconds go in a separate text block that follows the task. These two rules define where the elapsed-time clock, a marker in the form `[elapsed 252s]`, is placed in the format Anthropic measured with Claude Opus 5.5.